**curl exited cleanly. Can I log the chat as deleted?**

*My wrapper writes "deleted" to our records whenever the command finishes without an error. Is anything else worth checking first?*

Inspect the body's `type` before you write that record. A successful delete in the Compliance API for Claude Enterprise returns a small confirmation envelope with an `id` and a `type` discriminator, a string naming what happened. For Delete chat it looks like this:

```json
{
  "id": "claude_chat_01H5CWunD7RpVJ5bHa8RCkja",
  "type": "claude_chat_deleted"
}
```

Treat the chat delete as confirmed once `type` equals `claude_chat_deleted`. For Delete file, Delete project document, and Delete project, take the exact `type` value from each endpoint's response schema in the API reference. These deletes are permanent.